Before putting time into an unfamiliar financial model, Alice Fong of Anthropic's corporate finance and strategy team asks Claude for a summary of its key drivers and a flag on any structural issues. Writing in May 2026, she also noted a change in how far such diagnosis could go. A balance sheet that would not balance could now be followed through multiple tabs to its root cause by Claude for Excel, a product that had earlier been unable to follow cross-tab references.